**How far can a Managed Agents session's cap be tightened?**

Tightening is allowed down to just above what the session has already spent. Take a Claude Managed Agents (beta) session capped at $10 that has consumed $4 of list cost. A new cap of $5 is valid even though it is lower than the old one, a cap of $20 is valid too, and a cap of $4 or less is not. The field that carries the replacement is `max_list_cost`, written in cents, which makes the $5 cap "500".